Finding the right header for a Zoom Meeting SDK Custom UI symbol on Windows is a matter of four mappings, per the example in the partner-built Zoom plugin (anthropics/knowledge-work-plugins). The function `CreateCustomizedUIMgr()` comes from `zoom_customized_ui.h`. Both `ICustomizedUIMgr` and `ICustomizedUIMgrEvent` come from `customized_ui_mgr.h`. `ICustomizedVideoContainer` and the video elements come from `customized_video_container.h`, and `ICustomizedShareRender` comes from `customized_share_render.h`. Beyond these, the app includes `windows.h`, `cstdint`, `zoom_sdk.h` and `meeting_service_interface.h`. All four Custom UI headers are included by the `customized_ui/` path:

```cpp
#include <customized_ui/customized_share_render.h>
```